Rollback, in a Claude API thinking migration, means leaving adaptive thinking (`thinking.type` set to `"adaptive"`, depth set by `output_config.effort`) and going back to extended thinking (`thinking.type` set to `"enabled"`, depth set by `budget_tokens`). The model determines whether it is possible.

| Model | Rollback |
| --- | --- |
| Claude Opus 4.6 | Possible: restore the budget between turns |
| Claude Sonnet 4.6 | Possible: restore the budget between turns |
| Claude 4.7 and later | Not possible, because `"enabled"` is rejected |

Where it works, the next request misses the prompt cache, and extended thinking remains deprecated on both 4.6 models.